Dreams added two supported models on July 10, 2026: Claude Fable 5 and Claude Sonnet 5. At the time, the feature was offered on Claude Platform as a research preview. Its model support widened again on August 1, 2026, when Claude Opus 5 was added while Dreams was still labeled a research preview.